**Does the tool loop with thinking work outside the Claude API itself?**

*We deploy through a cloud provider. Is this pattern available there, and is it still a beta?*

Anthropic lists the Messages API tool loop with thinking, in which Claude's thinking block and tool call go back along with your tool result, as stable on seven platforms:

- Claude API
- Amazon Bedrock
- Amazon Bedrock (bedrock-runtime)
- Claude Platform on AWS
- Claude Models on Google Cloud (Anthropic managed)
- Claude Models on Google Cloud (Google managed)
- Microsoft Foundry

All seven carry the same stable status. The feature is also listed as eligible for ZDR (zero data retention), with the caveat that restrictions apply to Covered Models.